**Claude Code provider variables for Google and Microsoft services**

`CLAUDE_CODE_USE_VERTEX`, `CLAUDE_CODE_USE_ANTHROPIC_GOOGLE_CLOUD`, and `CLAUDE_CODE_USE_FOUNDRY` are Claude Code environment variables that select a Google or Microsoft provider:

- `CLAUDE_CODE_USE_VERTEX` selects Google Cloud's Agent Platform.
- `CLAUDE_CODE_USE_ANTHROPIC_GOOGLE_CLOUD` selects Claude Models on Google Cloud (Anthropic managed).
- `CLAUDE_CODE_USE_FOUNDRY` selects Microsoft Foundry.

The first two both involve Google Cloud but refer to separate offerings. The variable for Agent Platform carries `VERTEX` in its name rather than the product's own words.